# Pre-launch checklist for agents that start dynamic workflow runs

Work through these items before giving real batches, such as hundreds of documents, to a Claude Managed Agents agent with dynamic workflows (beta, `managed-agents-2026-04-01`). A run is the workflow's execution, and it creates its own threads, each an isolated agent context. The server sets the limits below; they are not configuration options.

- [ ] **Timing estimates don't depend on a fixed parallelism.** Today one run has at most 64 threads working at once and creates no more until one finishes. The API doesn't promise the number 64.
- [ ] **The batch fits the lifetime thread limit.** The limit is 1,000 threads over a run's life, and a run that goes over the server's limit ends with `result.error.type: "thread_limit_error"`. Don't assert that the count stays at or below 1,000, because a run might still pass it.
- [ ] **Pauses have an owner.** A run lives 24 hours by default. Time spent paused might count against that, so a run left paused can end with `result.error.type: "timeout_error"`. Your code has no way to set the lifetime, though the agent can give a run a shorter one.
- [ ] **A refused start is handled.** The server limits workflows in ways beyond these numbers. If it refuses a workflow at the start, a `workflow_run.error` event arrives and no run exists, so nothing should wait for that run to end.
- [ ] **Labels survive truncation.** Run names and phase names are cut to 64 characters, and descriptions to 256. If a name's distinguishing part is a suffix past character 64, two runs can look identical.